**Q:** I sent a request for a linked customer ten minutes ago and the Console's User profiles page still doesn't show it. Is something broken?

**A:** That delay is expected. The usage figures on that Claude Console page refresh roughly once an hour, and an individual request may need a few hours before it appears. Check again later before treating it as a fault.

For anyone building on Claude Platform OAuth linked billing (beta), there is a related rule: don't use these figures to halt a customer's usage at an amount you've chosen. Stopping usage at a limit is the job of the spend caps that the customer sets on their own side.